Cross-functional launches carry massive coordination overhead, because marketing, product, engineering and enablement are all working toward the same date. Asana Chief Product Officer Arnab Bose said a program manager can trade hours of spreadsheet stitching for a structured summary to review and decisions to make. An agent does the monitoring of workstreams, the flagging of dependencies and the status reporting, and raises items needing attention without being asked. Asana's name for it is the Launch Planner AI Teammate.